`/ramp`, the semester onboarding skill in the legal-clinic plugin of Anthropic's claude-for-legal repository, lists as its first verification habit "Every output is a starting point." Law clinic students are told what this means in practice: "If it went to a client or a court without you reading it critically, something went wrong." The habit covers anything the plugin generates, such as a first draft from the `/draft` command.